**`user_location` fields on an agent's `web_search` entry**

`user_location` is the `web_search` setting in Claude Managed Agents (beta header `managed-agents-2026-04-01`) that localizes search results. It is an object whose fields are the same as those of the Messages API `user_location` parameter. In the Python SDK:

```python
{
    "name": "web_search",
    "user_location": {
        "type": "approximate",
        "country": "US",
        "timezone": "America/Los_Angeles",
    },
}
```

Two values can get the request rejected: a `timezone` that is not a valid IANA time zone name, and a `country` that the search provider does not support.